**How do I make sure the Claude Haiku 4.5 model under my batch of nightly jobs stays exactly the same on the Claude API?**

Send the full model ID with its snapshot date:

```text
claude-haiku-4-5-20251001
```

Avoid the shorter `claude-haiku-4-5` for this purpose. That string is a convenience alias, which points to the most recent dated snapshot of its minor version. Anthropic guarantees that the underlying model stays constant for the lifetime of a model ID, and aliases fall outside that guarantee. The same advice holds for the other Claude 4.5 models on the Claude API: the dated ID pins, the alias doesn't. Pinning fixes the weights, though serving components such as the request router can still change.